Claude Models on Google Cloud comes in two offerings, Anthropic managed and Google managed, and the APIs listed for multilingual support (Claude's ability to work in many languages) are not the same. The Anthropic managed offering has two entries: the Messages API and Managed Agents. The Google managed offering has one: the Messages API. Each entry covers all Claude models.